# Worked example: a new LiteLLM gateway for Claude Desktop users on Okta

A team is standing up LiteLLM as the LLM gateway for Claude Desktop. Users sign in through Okta, and Claude Desktop sends each user's token with every request. The team has the LiteLLM Enterprise license, database and master key that this setup requires, and no user records yet.

**Validating the token.** The gateway checks three things. Signing keys come from the JWKS URL `https://YOUR_ORG.okta.com/oauth2/v1/keys`. The audience is the Okta client ID, and that line is required, since without it the gateway would accept tokens issued to other applications. The issuer equals the **Issuer URL** entered in Claude Desktop. If the team used a custom Okta authorization server, the JWKS URL would be the `jwks_uri` value from that server's metadata document.

**Identifying the user.** Someone proposes keying records on email. The team picks `sub`, Okta's immutable user ID, so a record survives a change of email or name. Most other OIDC providers also use `sub`, while Microsoft Entra ID uses `oid`.

**Creating records.** With `enforce_rbac: true`, LiteLLM refuses a token that doesn't identify a user, and LiteLLM also rejects a user with no record. Since no existing records need preserving, the team adds `user_id_upsert: true` under `litellm_jwtauth` so that records appear at first sign-in. All the validation settings stay.

The merged `config.yaml` settings:

```yaml
environment_variables:
  JWT_PUBLIC_KEY_URL: https://YOUR_ORG.okta.com/oauth2/v1/keys
  JWT_AUDIENCE: YOUR_CLIENT_ID
  JWT_ISSUER: https://YOUR_ORG.okta.com

general_settings:
  enable_jwt_auth: true
  litellm_jwtauth:
    user_id_jwt_field: sub
    enforce_rbac: true
    user_id_upsert: true
```

Without the last line, the team would create each record itself, using the person's `sub` value as the user ID.